**`"failed"` MCP status: environment and installation causes (Claude Agent SDK)**

A `"failed"` status on an MCP (Model Context Protocol) server in the Claude Agent SDK means that the server did not connect. Two common causes are worth checking. The first is missing environment variables: required tokens and credentials must be set, and for a stdio server, which runs as a local process, the `env` field must match what the server expects. The second is a server that isn't installed: for an `npx` command, the package must exist and Node.js must be in your PATH.